Lift-ticket software at a ski resort runs on a 2560x1440 screen, and the agent sends Claude (`claude-opus-5-6`) 1280x720 captures. Clicks were already being scaled up, but whenever Claude asks where the pointer is, the answer is twice too large.

Conversion has to run both ways. The beta computer toolset in the Python and TypeScript SDKs passes points through unchanged, so a driver whose screenshots differ in size from the display writes two helpers of its own:

- `to_display()` (`toDisplay()` in TypeScript) turns screenshot pixels into display pixels. Call it on every `coordinate` and `start_coordinate` before acting.
- `to_screenshot()` (`toScreenshot()`) goes the other way. Call it on the position that `cursor_position` reports.

```python
def to_screenshot(x: int, y: int) -> tuple[int, int]:
    return x * 1280 // 2560, y * 720 // 1440

def cursor_position(self, context, input):  # a method of the driver class
    x, y = to_screenshot(*self.display.cursor())  # display is your desktop wrapper
    return BetaComputerCursorPositionResult(x=x, y=y)
```

A `zoom` `region` is scaled by the same factor.